**Forwarding the thinking-block rejection unchanged**

"Forward the rejection unchanged" is a requirement that an LLM gateway for Claude Desktop on 3P must meet on models with preserved thinking. These models' thinking blocks are bound to earlier request content, so the provider can reject them. The gateway passes the provider's status code and error body to the session as they are. With both intact, the session strips the earlier thinking blocks from the request and retries, and the user sees nothing but the reply.